**I made `switch_tab` reply with the string "Switched." like my click handlers do. Is that valid for Claude's browser use tool?**

No. `switch_tab` is a tab-management member, along with `new_tab`, `list_tabs`, and `close_tab`, and those four return exactly one `browser_state` block (the block that reports tab information) with no text or image.

The remaining members of `browser_toolset_20260801` split two ways. Only `screenshot` and `zoom` require an `image` block. All the others return a `text` block, holding either the member's output or a short acknowledgment such as `Clicked element ref_2.` Your click handlers are therefore correct, and the tab handler is the one to change.